An asset manager receives a draft workbook on a target company with an income statement and a balance sheet, but no cash flow statement and nothing about the market. Is it finished? By the standard of the datapack-builder skill, in the investment-banking plugin of Anthropic's financial-services GitHub repository, it is not.

The content completeness items of the skill's final delivery checklist require complete financial statements: IS, BS and CF (income statement, balance sheet and cash flow). Operating metrics must be comprehensively captured. Normalization adjustments, such as adding a one-time restructuring charge back to EBITDA, must be documented, and assumptions must be clearly stated. The checklist also requires an executive summary that is clear, concise and impactful, investment highlights that are compelling, and market analysis that provides context. The manager's draft still needs its cash flow statement and its market analysis before delivery.